# Self-check: true or false on IAM for Claude Platform on AWS

Claude Platform on AWS authorizes API routes through AWS IAM actions in the `aws-external-anthropic` namespace. Judge each statement before reading its answer.

**1. `CreateInference` is the action for `POST /v1/messages/count_tokens`.**
False. Token counting maps to `CountTokens`, and `CreateInference` maps to `POST /v1/messages`.

**2. Allowing `Get*` and `List*` covers both model routes.**
True. `GetModel` authorizes `GET /v1/models/{id}`, and `ListModels` authorizes `GET /v1/models`.

**3. A read-only role sees metadata only.**
False. Action names follow the AWS `VerbNoun` convention so that `Get*` and `List*` mark a clean read-only boundary, but downloads sit inside it: file bytes through `GetFile`, skill content through `GetSkill` and batch results through `GetBatchInference`.

**4. A principal with `AnthropicLimitedAccess` can call `GET /v1/messages/batches/{id}/results`.**
True. `GetBatchInference` authorizes that route as well as the metadata route `GET /v1/messages/batches/{id}`. The `Get*` wildcard of this managed policy includes the action, as do those of `AnthropicReadOnlyAccess` and `AnthropicInferenceAccess`.

**5. `AnthropicSelfHostedEnvironmentAccess` permits reading a session's conversation history.**
True. It grants `GetSession` explicitly, whereas the three policies in item 4 include it by wildcard. `GetSession` reads metadata, events (`GET /v1/sessions/{id}/events` and `/events/stream`), resources, and threads with their own events and streams.

**6. After `CreateSession`, `UpdateSession`, `ArchiveSession` and `DeleteSession` are denied, the principal cannot stop any session.**
False. Those four denies block every write route under `/v1/sessions`. A principal that has `ProcessEnvironmentWork`, the action for self-hosted environment workers, can nonetheless stop a session running in a self-hosted environment.